**Retrying a Claude refusal after server tools ran**

Once server tools have run ahead of a refusal, resending the original request alone does not redeem the refusal's token. The retry needs to pick up the partial response, with the refusal's assistant content appended as an assistant message. Under fallback credit (beta `fallback-credit-2026-07-01`), this requirement is reported as a 400 error:

```text
fallback_credit_token: this token must be redeemed by continuing the partial response (append the assistant content from the refusal)
```